**Questions and answers about the Zoho Solo connector for Claude**

*I came across "Zoho Solo" while browsing things I can add to Claude. What is it, exactly?*

Zoho Solo is a listing in the Claude marketplace for the Zoho Solo MCP Server, which the listing also calls the Zoho Solo MCP connector. According to the listing, it lets AI assistants manage day-to-day business operations using natural language, so the person describes a task in ordinary words rather than operating the software step by step. The listing page carries an "Add to Claude" button for connecting it. Both names, "MCP Server" and "MCP connector", refer to the same product on that page.

*So Zoho Solo with Claude is basically just an invoicing tool, right?*

No, it covers more than invoices. The Zoho Solo listing in the Claude marketplace says the Zoho Solo MCP connector can work with contacts, tasks, events, expenses, invoices, payments, and other business data. Invoices are one of six named kinds of data, and the closing phrase "other business data" leaves the list open. Someone keeping track of customer contacts, scheduling events, or logging expenses is within the connector's stated scope just as much as someone sending bills or recording payments.

*I've used a few connectors that could only read data. Can the Zoho Solo one actually change records, or is that only true if permissions are set up?*

It can change records, and you're right that permissions are the condition. The Zoho Solo listing in the Claude marketplace puts it this way: "With the required permissions, it can create, update, and manage business records and activities." So the Zoho Solo MCP connector is not limited to reading. It can add new records, edit existing ones, and manage activities, but only once it has been given the permissions those actions require. The listing does not promise these abilities unconditionally.

*Tool list for the Zoho Solo MCP connector?*

The Zoho Solo listing in the Claude marketplace names four tools, each beginning with the prefix `ZohoMCP_`:

```
ZohoMCP_executeTool
ZohoMCP_getFeatures
ZohoMCP_getSchema
ZohoMCP_listTools
```

These four are the complete set shown for the Zoho Solo MCP connector, the server that lets AI assistants manage day-to-day business operations in natural language. The listing does not name separate tools for individual kinds of data such as contacts, invoices, or payments; the four names above are the ones it gives.